"This is a beta tunnel" on a tunnel's page in claude.ai means that no in-place upgrade exists for that Claude Enterprise MCP tunnel. It runs Helm chart 2 (or earlier) or the research preview's Docker Compose file. The way forward is a new tunnel, with the old one kept working until the replacement is done. Never change the chart of the old install: under Argo CD or `helm template`, nothing blocks chart 3 from replacing it.